**Q: Content mode is on, but my streamed Claude calls show no model output in the trace. Why?**

Content mode is the Anthropic SDK's OpenTelemetry setting that puts prompts and responses into spans (`ANTHROPIC_OPEN_TELEMETRY_TRACES_CONTENT_MODE=content`). For streams it has an extra condition: the `anthropic.messages.create` span carries the model response only if you read the stream through a particular method. That method depends on the SDK language:

| SDK | Method |
| --- | --- |
| Python and TypeScript | `messages.stream()` |
| Go | `Messages.NewStreaming()` |
| Java | `messages().createStreaming()` |
| C# | `Messages.CreateStreaming()` |
| PHP | `messages->createStream()` |
| Rust | `create_stream(params).accumulate()` |

A stream consumed some other way leaves the response out of the span, even with content mode enabled. Switch to the method listed for your language.